**Show full prompt** lets an administrator read the prompt offered under **Fix with Claude Code** in Claude Managed Agents risk detection. It is for reading; sending is the job of a second control, **Open in**, which delivers the prompt to Claude Code. Together they form one of two ways to apply the fix for a flagged agent, the other being a manual change through **Open agent**.